# Choosing cap amounts for three linked apps

A Billing member at Contoso is budgeting for three live apps that bill the company's Claude organization through Linked billing, a beta feature of Claude Platform OAuth. Each app can have a spend cap: a monthly limit, in US dollars, on what that app bills.

**Should one default cover all three?** On the Linked platforms page, **Default spend cap** offers **Set default** or **Edit**. The default is not shared out. At $100, each app without its own cap gets the full $100, so three such apps are allowed $300 between them. An app whose cap is later removed falls back to the default, or runs uncapped if none exists.

**Must a cap stay under the organization's limit?** No. Contoso's **Monthly spend limit** at https://platform.claude.com/spending/spend-limits covers all its usage, and an app's cap may exceed it. Both can refuse billed requests with `linked_organization_spend_limit_reached`.

**Is the cap a figure from the bill?** It counts token costs and web search fees at list prices, ahead of any negotiated discount. If Contoso has a discount, an app can hit its cap while the bill is still lower.

**Is it a hard ceiling?** The request that crosses the cap is served, and running requests finish, so the total can land above it. An app with many simultaneous requests can overshoot by more.

**Which values are accepted?** Whole dollars, with no practical maximum once an app is live. The minimum, $0 USD, refuses every request and produces no cap emails. Other caps email Admin and Billing members at 80 percent and at the cap.